**Before and after connecting an outside server to Claude**

Before connecting a server to Claude, a user should ask whether they trust the developer or organization behind it. During authentication, the requested permission scopes deserve a careful read. Once the connection is in use, the user should watch for tools that start behaving in unexpected ways. These three habits are part of Anthropic's safety advice for third-party connectors, and they apply to any connector not built by Anthropic, including ones with the Verified checkmark.